Thirty days, measured from the time a sandbox is created, is the retention period that Claude Managed Agents (beta) applies to sandbox state. A developer returning to an old session should treat its history and its sandbox separately. The history remains until the session is deleted, while the state of the sandbox is held for that 30-day window.